# Worked example: calling List Environments and reading one result

This example lists environments on the Claude API with curl, using the beta endpoint `GET /v1/environments`:

```bash
curl https://api.anthropic.com/v1/environments \
    -H 'anthropic-version: 2026-10-21' \
    -H 'anthropic-beta: managed-agents-2026-04-01' \
    -H "Authorization: Bearer $ANTHROPIC_API_KEY"
```

The API key travels as a bearer token, and `managed-agents-2026-04-01` is the Managed Agents beta value. The method accepts three optional headers: `anthropic-version` (a string), `anthropic-beta` (an array of `AnthropicBeta`) and `anthropic-workspace-id` (a string). This call sends the first two.

A sample 200 response holds this environment in its `data` array:

```json
{
  "id": "env_011CZkZ9X2dpNyB7HsEFoRfW",
  "archived_at": null,
  "config": {
    "networking": {
      "allow_mcp_servers": false,
      "allow_package_managers": true,
      "allowed_hosts": ["api.example.com"],
      "type": "limited"
    },
    "packages": {
      "apt": [], "cargo": [], "gem": [], "go": [], "npm": [],
      "pip": ["pandas", "numpy"],
      "type": "packages"
    },
    "type": "cloud"
  },
  "created_at": "2026-03-15T10:00:00Z",
  "description": "Python environment with data-analysis packages.",
  "metadata": {},
  "name": "python-data-analysis",
  "type": "environment",
  "updated_at": "2026-03-15T10:00:00Z",
  "scope": "organization"
}
```

At the top level sit ten fields: `id`, `archived_at`, `config`, `created_at`, `description`, `metadata`, `name`, `type`, `updated_at` and `scope`. Here `type` is `"environment"`, `scope` is `"organization"` and `archived_at` is null.

Inside `config`, whose own `type` is `"cloud"`, the `networking` object is of type `"limited"`. It sets `allow_mcp_servers` to false, sets `allow_package_managers` to true, and names a single host, `api.example.com`, in `allowed_hosts`.

The `packages` object, of type `"packages"`, carries a separate array for each of six package managers: `apt`, `cargo`, `gem`, `go`, `npm` and `pip`. Only `pip` is filled in for this environment, with `pandas` and `numpy`.